A man who trades most days is tired of watching prices in one window, reading research in another and placing orders in a third. etoro Edge was built for active traders like him. It is a pro-grade, customisable desktop workspace from etoro that brings market monitoring, research, trading, and portfolio management together, and it launched in July 2026. If he asks who wrote the software, etoro's answer is that AI wrote 100% of Edge's code, with engineers overseeing every change. The company also says that a platform like Edge would once have taken more than a year to build. Both claims are etoro's, reported in Anthropic's customer case study, which says three engineers and Claude carried Edge from May to launch.